**Handling a 403 when renaming an RBAC Group**

If a request to rename an RBAC Group through the Claude API fails with HTTP status 403, read `error.details.error_code` in the response body. For the Update RBAC Group endpoint, which is limited to Claude Enterprise organizations, the specific code paired with status 403 is `sandbox_egress_restricted`. Error handling should cover more than that one code, since any Claude API method, this one included, can also respond with the general HTTP errors.